Holding the key and bucket yourself is half of what lets a Claude Platform application get by with one user profile. The other half is answering No when asked the question about your end users. With both true, a single profile covers everything the application does under Enterprise Frontier Safeguards (EFS), the setup known as using one user profile for your whole application. Keep that profile paired with the key and bucket that you hold, and don't use it with any others.